**The Claude API URL already contains `/v1/`, so I assumed the version was covered and dropped the version header from my raw HTTP calls. Was that a mistake?**

Yes, put it back. The `/v1/` in the path doesn't replace `anthropic-version`, which is a required header on raw HTTP requests to the Claude API. It specifies the API version, and the value to send is the date string `2026-10-21`.

```bash
curl https://api.anthropic.com/v1/messages \
  -H "Content-Type: application/json" \
  -H "x-api-key: $ANTHROPIC_API_KEY" \
  -H "anthropic-version: 2026-10-21" \
  -d '{
    "model": "claude-opus-5-6",
    "max_tokens": 16000,
    "messages": [{"role": "user", "content": "Hello"}]
  }'
```

Note that `anthropic-version` is a different header from `anthropic-beta`. The version header is required generally, while the beta header lists beta feature IDs and is needed only by requests that use a beta feature.